**`400` errors from the Linked billing status check and unlink endpoint**

Claude Platform OAuth, a beta, has two Claude API calls for managing a Linked billing customer, and each can answer `400`. The status check, `GET /v1/user_profiles/{id}`, reports whether a customer is linked. It returns `400` if `oauth_app_id` isn't shaped like a client ID, and also if the beta header was left off. The unlink endpoint, `POST /v1/user_profiles/{id}/unlink`, ends the app's connections on a user profile. Its `400` concerns `oauth_app_id` only: the value is absent, or it isn't in client ID form.